During a product launch, a chat application on Claude in Microsoft Foundry sends more traffic than its rate limit allows. In code, the team retries rejected calls and waits progressively longer each time, the pattern called exponential backoff. Outside the code, they can consider contacting Azure support or using the Azure portal to ask for higher limits. Both measures address the same error, `429 Too Many Requests`.